A conversation already in progress doesn't lose its earlier reasoning when it is switched from Claude Opus 4.8 to Claude Fable 5.2. Suppose several Messages API turns ran on Claude Opus 4.8 with thinking turned on, and the next request names `claude-fable-5-2` as its model. The reasoning from those turns carries over, because Claude Fable 5.2 is able to read the `thinking` blocks that Claude Opus 4.8 left in the history.